**Q: So Base44 picks a model for me automatically, but I can still override it and choose my own. Is that how it works?**

Yes, both parts are right. Base44, the platform that builds apps from natural language descriptions, offers smart routing, which automatically uses Claude for starting new apps and refining interfaces. Those are only defaults: users keep full control to override them and choose their model directly. According to Anthropic's Base44 case study, many users select Claude manually, and they frequently pick it for the same two jobs of starting apps and refining interfaces. The Base44 team's chosen default model for app generation was Claude Sonnet.